A working session that Claude starts from a Slack channel is billed in Claude Tag as channel work, which goes to the organization's usage balance. Several lighter activities are free by contrast. When Claude reads a channel or group DM, decides whether to reply, or gives a short reply from what it already knows, nothing is billed and nothing counts toward any limit.